**`session.error` events in sessions with S3 resources**

`session.error` is an event type in the sessions of Anthropic's beta API, which live under `/anthropic/v1/sessions`. In a session that has an `s3_mount` or `s3_object` resource, these events report a failed mount or copy, or a `working_directory` that cannot be created. They can report other causes as well, so those cases are not a complete list.